New plugin content cannot be uploaded through the Plugins API for as long as a Claude Enterprise organization's customer-managed encryption key stays unavailable. A team shipping its first plugin and a team shipping an update to an existing plugin hit the same wall: the request fails with status `400`, carrying `cmek_key_network_blocked` or `cmek_key_disabled`, and it may instead fail with `503`. The two blocked operations are the plugin create (`POST /v1/organizations/plugins`) and the version create (`POST /v1/organizations/plugins/{plugin_id}/versions`). Restoring the key ends these failures.